**Q: Teleport refuses to stash because something "is now a folder in place of a tracked file or link". How do I get past it?**

There are two fixes. Either commit the change, or move the folder somewhere else. Then run the teleport again, with `claude --teleport` from your shell or `/teleport` inside a Claude Code session.

The "Nothing was stashed" error comes up when you pull a cloud session into your terminal, choose the stash option, and a path that git tracks as a file or link has become a folder. The message names that path in quotes, so you know which folder to deal with. Claude Code declined to stash because doing so could delete the folder's files for good.